**Q: I've documented plenty of warehouses, and joins always matter more than column lists. My understanding is that the domain template in the Data Analyst plugin's data-context-extractor skill covers both for each table. Is that so?**

That's right. Each table entry in Anthropic's domain template has a column table headed Column, Type, Description and Notes, and the Notes cell holds a gotcha, context or a marker such as "Nullable". Below it comes a list of relationships, covering joins on a join key and parent-child links via a foreign key. Nested/struct fields follow, if applicable.

```markdown
**Relationships**:
- Joins to `[OTHER_TABLE]` on `[JOIN_KEY]`
- Parent of `[CHILD_TABLE]` via `[FOREIGN_KEY]`

**Nested/Struct Fields** (if applicable):
- `[struct_name].[field_1]`: [DESCRIPTION]
```